From December 19, 2025 until February 19, 2026, one Haiku model sat in the deprecated state on the Claude API: it still answered requests, but Anthropic no longer recommended it and had assigned it a retirement date. On the second date it was retired, and the Messages API now responds to its ID with a 404 `not_found_error`. This was Claude Haiku 3.5, or `claude-3-5-haiku-20241022`. Code that still names it should migrate to the recommended `claude-haiku-4-5-20251001` or another active model.